# Decision guide: where guidance belongs in an MCP server

Authors of Model Context Protocol (MCP) servers, protocol version 2026-07-28, have several places to put text and rules. The right one depends on the audience and on whether the rule must hold.

**Is it a task that a person chooses to start?** Write a prompt, a parameterized instruction template. Prompts are under user control and need explicit invocation rather than automatic triggering, while the application's implementers decide how the interface looks. A prompt suits a whole workflow: "Plan a vacation" guides the model to pair resources (read-only context such as calendar availability and travel history) with tools (`searchFlights`, `searchHotels`, `checkWeather`, `bookVacation`, `createCalendarEvent`, `sendEmail`) spread over different servers, first to gather context and then to make the booking.

**Is it advice about the server as a whole?** Return `instructions` in the `server/discover` result. The field holds an ordinary string, which the AI application can add to the model's context:

```json
{
  "instructions": "Call searchFlights and searchHotels before bookVacation. Search results expire after 10 minutes."
}
```

The first sentence gives an order for tool calls, and the second gives a time limit.

**Is it a permission or limit that must always apply?** Implement it in the server's code. The model may not see the string above, and may not follow it.

**Is it a label for display or logs?** Use `description` in `serverInfo`, which isn't meant for the model.

| Need | Place |
| - | - |
| User-started workflow | Prompt |
| Tool order and general usage | `instructions` |
| Enforced rule | Server code |
| Display and logging | `description` in `serverInfo` |